Every time a landscaping contractor wins a job, he opens the last customer's agreement and retypes the name, address and price. Twice he has left an old customer's name in the new copy. The Propper plugin for Claude, which creates, sends and tracks agreements for e-signature, lists a skill for documents like his: `build-gen-template`. It turns a document that gets rewritten for every customer into a reusable template. The skill finds the values that change between copies, replaces them with merge fields, which are placeholders filled in for each new document, and declares the data behind those fields. In his agreement, the name, address and price are the changing values, so they are the parts that would become merge fields.